**A status that vanished because of the request itself**

The way you asked can be the reason a customer seems to have no Enterprise Frontier Safeguards (EFS) status. Certain Claude API betas drop the `programs` field (`Programs` in C# and Go), and `programs.efs` sits inside it. So before investigating marks or contacting anyone, fetch that one user profile again with a cleaner request. The betas to exclude are all those with a name starting `user-profiles-`.